**How many messages do I get on Claude Pro? I want an exact number.**

The Claude Pro plan gives more usage per session than the Free plan, but the number of messages you can send varies, so one figure wouldn't hold. It depends on three things:

- **Message length**, including the length of any files you attach.
- **The length of your current conversation.**
- **The model or feature you use.**

A session of short questions in a fresh chat and a session spent discussing long attached files deep in a lengthy conversation won't yield the same message count, even though both run on the same Pro subscription.